# Questions and Answers: Quality Standards and Output in plugin-dev Agent Templates

These answers concern the analysis, generation and validation templates in `system-prompt-design.md`, a guide to agent system prompts in the plugin-dev toolkit for Claude Code plugins, found in Anthropic's claude-plugins-official repository.

**How precisely must problems be located?**
The analysis template demands a file:line reference (file name and line number) for every finding. The validation template says that all violations include specific locations.

**Which severity levels are used?**
Analysis agents categorize issues as critical, major or minor. Validation agents must indicate severity clearly, and their output counts violations under two headings, Critical and Warnings.

**What does an analysis report look like?**
It opens with a Summary of 2-3 sentences, then lists Critical Issues, Major Issues, Minor Issues and Recommendations. A critical issue takes this form:

```markdown
- [file:line] - [Issue description] - [Recommendation]
```

**What does a validation report look like?**
It starts with "Validation Result: [PASS/FAIL]", continues with a Summary and the count of violations found, and ends with Recommendations.

**Must the agent propose remedies?**
Both templates say so. Analysis recommendations must be specific and actionable, and validation requires fix suggestions.

**Does either reviewing template have a standard that the other lacks?**
The analysis template asks for positive observations for balance, while the validation template sets a standard of no false positives.

**What is expected of generated code, tests or documentation?**
Under the generation template, output follows project conventions (the agent checks CLAUDE.md), includes error handling, and is well documented and clear. It should also have clear, descriptive naming and comprehensive coverage.